# Files and Landlock in the OpenShell demo policy

The anthropics/claude-quickstarts repository includes a demo, in `managed-agents/self-hosted-sandboxes/openshell`, that runs each Claude Managed Agents session inside an NVIDIA OpenShell sandbox on your own hardware. OpenShell is an open source runtime for agents, and the demo's `policy.yaml` tells it what a sandbox may do. That file has three parts: `filesystem_policy`, `landlock`, and `network_policies`. The first two work together to govern files.

`filesystem_policy` is a list of the paths that a process in the sandbox can open. A path left off the list is closed to reads as well as writes, which is why `ls /` fails in this demo. These rules are fixed from the moment a sandbox starts. Editing them has no effect on a sandbox that already exists, and the change requires a new one.

`landlock` is named for the Linux kernel feature that enforces the listed paths. Its setting decides what happens on a kernel that cannot enforce them. Under `hard_requirement`, the sandbox does not start. Under `best_effort`, which is OpenShell's default, the sandbox starts anyway and runs without the file rules.

The demo lets a sandbox write in two places, `/workspace` and `/tmp`. Both directories are executable as well as writable, so the agent can write a program into either one and then run it. Such a program stays under the same policy as everything else in the sandbox.